A backend engineer tidied his list of Claude Code background sessions and then noticed that a half-finished migration script had gone. Claude had written it in the session's worktree, the isolated git checkout that Claude creates under `.claude/worktrees/` before editing, and nobody had committed it.

The two ways of deleting a session treat that worktree differently. Pressing `Ctrl+X` twice in agent view (`claude agents`, in research preview) removes the worktree Claude created, and any uncommitted changes go with it. He should commit whatever he wants to keep before using that shortcut.

The shell command `claude rm <id>` is more cautious. If the worktree holds uncommitted changes, `claude rm` leaves the worktree in place and also leaves the session's row in the list.